**Frequent identity provider maintenance and gateway sessions**

While the identity provider (IdP) behind a Claude apps gateway is unavailable, nobody can log in anew, and any attempt to refresh a session is told to try again. Those refreshes go through after the IdP returns. Developers who already hold a session continue working until its lifetime runs out. An organization whose IdP is often down for maintenance should therefore lengthen that lifetime by raising `ttl_hours`.